A continuation is a request that asks the model to carry on from an interrupted response. On Claude Sonnet 5.6 it belongs in the user message, because the model rejects prefill (ending the conversation on an assistant turn that you supplied) with a 400 error. Wording such as this does the job, with the bracketed placeholder standing for the text that the earlier response ended with:

```text
Your previous response was interrupted and ended with `[previous_response]`. Continue from where you left off.
```